### Finance wants token totals per team, and I don't know where to pull them

*Each team at our company has its own workspace in Claude Console. Is there an API that tells me token consumption per workspace, ideally split by model too?*

Call `/v1/organizations/usage_report/messages`, the usage endpoint of the Usage and Cost API. It covers consumption across your whole organization and breaks it down by model, workspace, and service tier. Tokens come back in four categories: uncached input, cached input, cache creation, and output.

The endpoint belongs to the Admin API, so you need Admin API credentials; a key scoped to a single workspace doesn't work. The Usage and Cost API is legacy and is supported for Claude Console organizations. If this is a new integration, use the Usage and Cost Analytics API, which is in beta.